The Sight Reading plugin for Claude is made up of two skills. The first, piano-exercises, writes piano sight-reading exercises. The second, piano-lesson-plan, produces lesson plans and works for any piece. Between them, the two skills cover both jobs that the plugin's listing in the Claude marketplace describes: generating exercises and planning lessons.